**Worked Example: Preparing a Production with Epiq Discover and Claude**

A user who has added the Epiq Discover tools to Claude wants a Bates-numbered production, a set of produced documents identified by Bates numbers, from a project on the Epiq Discover eDiscovery platform.

The work begins with the project, because the tools expect it to be resolved before anything else is done. `list_projects` shows the projects, and `set_active_project` selects the one to work in.

Next comes a look at the material. The tools can retrieve a document's metadata, text or markup and show its history. They also support summarization, tagging and coding, coding-form management and promotion to review. Here, `list_tags` shows the tags, `manage_saved_searches` works with saved searches, and `manage_coding_forms` handles coding forms. `list_productions` shows the productions, and `list_job_templates` shows job templates.

The user then names a production template. Epiq Discover resolves names on the server for projects, saved searches, folders, tags, coding forms and production templates. Suppose the name the user gives matches more than one template. The tool replies with the candidates, and the user picks the intended one.

Creating the production calls `create_production`, and this is where the sequence needs a person. That tool is one of four destructive tools that require human approval; the others are `create_project`, `run_document_action` and `delete_file`. The production goes ahead only once a human approves it.

For following jobs afterward, the same family of tools includes `get_jobs` and `manage_job`.